An estimated baseline is the fallback in the `/claude-api cost-optimize` workflow when the user declines to pay for a baseline run. It approximates Claude API cost per task from two inputs: the project's code and any bill figure the user can read off the Console. The number is labeled as an estimate in the report, so that it is not taken for a measurement, and the cost audit then continues with its remaining steps.